**How to reply to a chat thread with the Zoom Windows Meeting SDK**

These steps follow the Windows chat example in the partner-built Zoom plugin, part of Anthropic's knowledge-work-plugins repository on GitHub.

1. Wait until the app has joined the meeting. The chat controller, `IMeetingChatController`, is unavailable unless the status is `MEETING_STATUS_INMEETING`, which the example lists as a common pitfall.
2. Get the ID of the thread from `IChatMsgInfo::GetThreadID()`. `IChatMsgInfo` is the SDK's chat message object.
3. Ask the controller for its message builder, an `IChatMsgInfoBuilder`.
4. Put the reply text in `SetContent(const zchar_t*)` and the recipient in `SetReceiver(unsigned int)`, where 0 addresses everyone.
5. Choose a type with `SetMessageType(SDKChatMessageType)`.
6. Pass the thread ID to `SetThreadId(const zchar_t*)`, then build and send.

```cpp
void sendThreadedReply(const wchar_t* threadId, const wchar_t* message) {
    if (!g_chatController) return;

    IChatMsgInfoBuilder* builder = g_chatController->GetChatMessageBuilder();
    if (!builder) return;

    builder->SetContent(message);
    builder->SetReceiver(0);
    builder->SetMessageType(SDKChatMessageType_To_All);
    builder->SetThreadId(threadId);  // Reply to existing thread

    IChatMsgInfo* msgInfo = builder->Build();
    if (msgInfo) {
        g_chatController->SendChatMsgTo(msgInfo);
    }
}
```

Here `g_chatController` is the global pointer to the controller. The reply uses `SDKChatMessageType_To_All`, the type for everyone and one of five values in the enum. The other four are `SDKChatMessageType_To_Individual` for a private message, `SDKChatMessageType_To_Individual_Panelist` for a webinar panelist, `SDKChatMessageType_To_WaitingRoomUsers` for the waiting room, and `SDKChatMessageType_To_None`, which is marked invalid.